**Claude Fable 5.2 or Claude Opus 5.6: which reaches more platforms for compaction with kept thinking?**

It's a tie, since both appear on the same four. Compaction and preserved thinking, the beta that keeps thinking blocks valid in turns following an API-written summary, lists Claude Fable 5.2 and Claude Opus 5.6 on the Claude API, Claude Models on Google Cloud (Google managed), Microsoft Foundry (hosted on Anthropic) and Claude Platform on AWS.

Both are missing from the lists for Amazon Bedrock and Microsoft Foundry (hosted on Azure). On those two platforms Claude Opus 5.5 is the listed Opus model, and Amazon Bedrock also lists Claude Fable 5.1. Use the Messages API with the `compact-2026-09-04` beta header.